Monday's inventory report never arrived, and a warehouse systems administrator has to find out whether the weekend job ran at all.

Claude Managed Agents tracks each firing of a scheduled deployment as a deployment run, with an ID prefixed `drun_`. The run carries `trigger_context:{type:"schedule"|"manual", scheduled_at}`, which shows whether the schedule or a manual request fired it. A successful run has a `session_id`. A failed one has an `error.type` such as `environment_archived_error`, `agent_archived_error` or `session_rate_limited_error`. She lists the runs, adding the `has_error=true` filter to see only failures:

```
GET /v1/deployment_runs?deployment_id=<deployment id>&has_error=true
```

Suppose she finds `session_rate_limited_error`. Rate-limited triggers are recorded with no immediate retry, and the deployment tries again at its next scheduled occurrence, which would explain a single missing report.